A ticket-resale marketplace reaches Claude through Claude Models on Google Cloud (Google managed). Its architect wants a separate worker, running under a different identity, to pick up refused requests and resend them to another model at the reduced price. She asks which workspace the discount belongs to.

On this platform there is no workspace to name. The discount comes from fallback credit, a Messages API beta in which a refusal returns a `fallback_credit_token` for the retry. Claude Models on Google Cloud (Google managed), Amazon Bedrock, and Amazon Bedrock (bedrock-runtime) have no workspaces, so the token is bound to your caller identity.

The design should therefore send the retry under the caller identity that received the refusal, within 5 minutes and to a permitted fallback model. These three platforms take the beta header `fallback-credit-2026-07-01` or `fallback-credit-2026-06-01`.